Adding a Zoom workspace floor map and updating one use the same request, `POST /workspaces/floormap/files`. Fetching the map for a location uses `GET /workspaces/locations/{locationId}/floor_map`. Removal goes through a path that does not mention floor maps at all: `DELETE /workspaces/{locationId}/background`, summarized as "Delete Workspace floor map". The partner-built Zoom plugin in anthropics/knowledge-work-plugins lists these endpoints under the Workspaces tag of its Zoom Rooms API reference, `rooms.md`.